**Is INC-2030.md in Anthropic's On-Call Kit a write-up of a real outage?**

No. The file `test-fixtures/corpus/threads/INC-2030.md` in the GitHub repository anthropics/oncall-kit is invented, and its heading marks it "FICTIONAL — test fixture". It is a short incident thread dated 2026-05-17. An alert named `deploy-error-rate` fires at 16:52, although release r-4412 went out at 16:10 and 5xx server errors were visibly climbing from 16:12. A responder, Priya Shah, rolls the release back first and says the alert's evaluation window "should be 5m not 30m for this one." Once the baseline is restored, she flags the alert for review because it fired 40 minutes late.